**Q: I've worked with MCP servers for a while, and now my company wants an enterprise-grade one rolled out to people who use Claude Desktop. Which feature is meant for that?**

Desktop extensions. Claude Desktop supports desktop extensions, and they can be used to deploy enterprise-grade servers for MCP, the open standard. The Claude Help Center covers this use in "Deploying enterprise-grade MCP servers with desktop extensions," which is part of the Desktop extensions group in the Claude Desktop collection. The same group holds two related articles: "Enabling and using the desktop extension allowlist" and "Getting Started with Local MCP Servers on Claude Desktop."